The engineers at a veterinary clinic chain want an agent that drafts supply orders. Their permissions are all written as AWS IAM policies, and they do not want a second access system to maintain for one agent.

Claude Managed Agents on Amazon Bedrock matches that setup. It launched in beta on December 1, 2026. Three things about it were stated at launch: AWS operates the service, AWS bills the usage, and AWS IAM controls access.

For the clinic chain, this means the question of who may use the ordering agent is settled in IAM, alongside the rest of its AWS permissions, and the charges for the agent come from AWS. The offering launched as a beta, so the team should treat it as one when deciding how much of the ordering process to hand over.